**Q: I figured my MCP client could announce its extensions once when it connects and be done. Is that how a server finds out?**

No, the declaration travels with each request. A Model Context Protocol (MCP) client sends `io.modelcontextprotocol/clientCapabilities` in every request's `_meta`, and it declares extension support in the `extensions` field of those capabilities. Reading from the outside in, the path is the request's `_meta`, then `io.modelcontextprotocol/clientCapabilities`, then `extensions`. Your declaration alone does not activate anything, because extensions are opt-in and the server must declare support as well. Your client checks that side by reading the server's `extensions` from its `server/discover` response.